First position in the history belongs to the summary, beginning with the request that immediately follows its arrival and continuing on each request after that. The Claude API takes it either as a standalone `assistant` message or as the opening content block of the first message that was left out of the summary. The request that first places it there is the adopting request, and the summary itself is the signed `compaction` block of on-demand compaction (beta `compact-2026-09-04`).